`workspace_id` was removed from the API keys that the Admin API returns in Claude API version `2026-10-21`. Its replacement is `scope.workspace_id`, which contains the ID of the workspace the key belongs to, and the default workspace counts as such a workspace. One case has no value to read: a key scoped to the organization has no `scope.workspace_id`.